**Text blocks set the grain of a search result citation**

Each `{"type": "text", "text": ...}` item inside a `search_result` block's `content` array is the finest unit the Claude Messages API can cite. A `search_result` block carries your own retrieved content with a `source` and a `title`. When a supported model such as `claude-opus-5-6` cites it, the citation covers one or more complete text blocks, never a substring of a block. Precision therefore depends on how you divide the content before sending it: several short blocks allow tighter citations than one long block.